**Where to read the match rate of a TRES balance check**

For the overall result of a TRES Finance balance check against DeBank, a reader looks at the match rate percentage and the totals beside it: wallets checked, assets compared, and how many assets came out matched, minor, major, missing (in TRES but not DeBank), untracked (in DeBank but not TRES) or as DeFi positions. These figures sit on the summary cards of the report produced by tres-asset-balance-validation, a skill shipped in the TRES Finance plugin for Claude Code.